Four curriculum writers at an education company each chat with Claude separately, then copy useful answers into a group email so the others can see them. Wei, the newest writer, often repeats work that a teammate already finished the week before.

On a Claude for Work plan (Team or Enterprise), the team can move into one shared Claude project. Multiple members can contribute documents, create chats and work together within the same project environment. Chats in a project can also be made public, so that teammates can view the work and build on it; this replaces the copy-and-paste emails. Members who need to update the project knowledge require the "Can edit" permission, since "Can view" allows viewing and chatting but no changes. Context is not shared across separate chats, so conclusions that Claude should use everywhere need adding to the project knowledge base.